**Q: Sales keeps asking if clients of our Claude-powered flashcard generator could toggle which tools Claude uses, purely opt-in. We've classified it as non-promptable. Harmless, surely?**

It conflicts with that classification. In a non-promptable offering on Claude Platform, you, the builder, write every instruction. End customers can't change the system prompt, choose Claude's tools, or add "custom instructions," and making any of these opt-in doesn't create an exception. A tool toggle is exactly the second item on that list. You can keep tool selection in your own hands and stay within the guardrail. If sales needs the toggle badly enough, look at "Requirements for promptable and non-promptable offerings" to see what a promptable offering requires.